**The aiohttp transport is now built in**

Version 1.x of the `anthropic` Python SDK carries its own aiohttp transport, so `DefaultAioHttpClient()` no longer depends on a separate package to supply it. Installing the SDK with its `aiohttp` extra adds just `aiohttp`:

```
anthropic[aiohttp]>=1,<2
```

For a project upgrading from 0.x, this leaves one pin that may have become redundant. If it was declared only to get that client working, the entry to delete is `httpx-aiohttp`.